**Q: I'm new to Anthropic's Small Business plugin. What is the lead-finder skill, and what is its gotchas file for?**

Lead-finder is one of the skills in Anthropic's Small Business plugin, which lives in the GitHub repository anthropics/knowledge-work-plugins. The skill builds prospect lists, meaning lists of companies a small business owner could call to win new customers. Its reference file `small-business/skills/lead-finder/reference/gotchas.md` catalogs "Failure modes that produce a list nobody calls, or worse, one that damages the owner." Each entry explains why the mistake matters and contrasts a bad approach with a good one. The entries cover asking owners to describe their ideal customer, oversized lists, fabricated email addresses, invented buying signals, unapproved CRM writes, dead companies, and stalling when Apollo isn't connected.